**How do I get the `ant` CLI onto an `ubuntu-latest` runner at a fixed version?**

Download the release tarball from GitHub and extract the binary into `/usr/local/bin`. This GitHub Actions step pins version 2.24.0 of `ant`, the command-line tool for the Claude API:

```yaml
- name: Install the ant CLI
  run: |
    VERSION=2.24.0
    curl -fsSL "https://github.com/anthropics/anthropic-cli/releases/download/v${VERSION}/ant_${VERSION}_linux_amd64.tar.gz" | sudo tar -xz -C /usr/local/bin ant
```

The release tag in the URL carries a `v` prefix, while the archive name uses the bare version number, and the archive is the Linux amd64 build. Change `VERSION` to select another release. If the job runs `ant apply`, that command needs CLI version 1.30.0 or later.